Claude Haiku 5.5's tokenizer differs from the one in Claude Haiku 4.5 and matches the newer tokenizer used by Claude 4.7 and later models. Identical text produces approximately 30 percent more tokens under it, with the exact increase depending on the content. Requests and responses keep the same shape, but anything measured or budgeted in tokens shifts. Developers migrating should recount their prompts, then revisit `max_tokens` values and cost estimates.